`type` is an optional field in the response of the Delete project endpoint of Anthropic's Compliance API (`DELETE /v1/compliance/apps/projects/{project_id}`). It is a constant string whose purpose is to confirm that the Claude project was deleted. Its value is `"claude_project_deleted"`, which is also its default. In the JSON body it appears as:

```json
"type": "claude_project_deleted"
```